**Importing only what you need into Claude Desktop on 3P**

A user of Claude Desktop on third-party (3P) who wants only local sessions can skip the **Chats** step, which deals with the claude.ai export. One who wants only claude.ai history can skip **Claude & Code**, the step for sessions on the machine. **Review** follows those two. If an imported project's name matches an existing project, an extra **Duplicates** step shows up once the import is done, and otherwise it never appears. These steps make up the **Import from Claude** wizard.